Kwame leads a team whose API-design agent has a stronger model on call. He wants it consulted about idempotency keys, not about field names, and asks where that rule belongs.

In Claude Managed Agents (beta header `managed-agents-2026-04-01`), it belongs in the agent's system prompt. The advisor, a more capable model listed in the `multiagent` roster, appears to the working model as an `advisor` tool that takes no input, so the prompt's job is to control when the tool is used. In Python, Kwame passes this as `system=SYSTEM` to `client.beta.agents.create`:

```python
SYSTEM = """You are a backend engineer designing HTTP APIs.
You have an advisor: a more capable model that can review your conversation so far and
send back guidance. Consult it with the advisor tool before you commit to any decision
that would be expensive to reverse once clients depend on it: identifier and idempotency
schemes, pagination contracts, error semantics, versioning. Do routine drafting yourself.
When you consult, act on the guidance you get back and say what you changed."""
```

The prompt names the costly decisions, keeps routine drafting with the working model, and asks for a report of changes.